**Two tokens and their lifetimes in Google Cloud federation to the Claude API**

Workload Identity Federation (WIF) lets a Google Cloud workload call the Claude API by proving its Google identity. Two different tokens are involved, and each expires on its own schedule.

The first is the Google identity token. The workload requests it from the instance metadata server, Google signs it for the service account attached to the workload, and it is valid for roughly 1 hour.

The second is the Claude API access token. The workload obtains it by presenting the identity token at `POST /v1/oauth/token`. A successful response contains an `access_token` that starts with `sk-ant-oat01-` and an `expires_in` value counted in seconds. Claude API requests carry this second token.

Since both tokens expire, something has to repeat the fetch and the exchange. An Anthropic SDK runs that loop when it receives the identity token option for its language:

| Language | Option |
|---|---|
| Python | `identity_token_provider` |
| TypeScript | `identityTokenProvider` |
| PHP | `identityProvider` |
| C# | `IdentityTokenProvider` |
| Go | `option.WithFederationTokenProvider()` |
| Java | `IdentityTokenConfig` |
| Rust | `.identity_token()` |

Where the option takes a token provider, the provider should return a fresh identity token from the metadata server. Before expiry the SDK calls the provider again and redoes the exchange automatically.

A shell script has no SDK to do this work. If it runs longer than the access token's `expires_in`, the script must refresh on a timer and call `POST /v1/oauth/token` again itself.